A company's contracts manager, who is not an attorney, wants to map a supplier dispute against what a court would require and then talk to counsel. When the `## Who's using this` Role is set to Non-lawyer, the /claim-chart skill in Anthropic's litigation-legal plugin (claude-for-legal repository) still delivers the chart, but with a warning. The warning says the chart is a research draft, not a legal filing. Serving contentions, filing a brief or relying on it for a merits opinion has Rule 11 and substantive legal consequences. An attorney in the relevant jurisdiction must review it before any legal use.

Alongside the chart, Claude is told to generate a one-page brief to bring to an attorney. It covers the claim or patent, side, jurisdiction, phase, elements, the supported / gap / needs-discovery counts, and the three most load-bearing open questions.